# Where Claude Code looks for a dangerous `rm`

Claude Code protects a set of directories, called critical paths, from `rm` and `rmdir`. The filesystem root, your home directory, and your working directory are among them. Wrapping a removal in other shell syntax does not by itself hide it, because Claude Code also examines nested commands and inline scripts.

## Nested commands

Four constructs are opened and inspected: a subshell written `(...)`, a brace group written `{ ...; }`, command substitution written `$(...)` or with backticks, and process substitution written `<(...)`. Both lines below are recognized as removals of the home directory:

```bash
(rm -rf ~)
echo "$(rm -rf ~)"
```

## Inline scripts

An inline script is text handed to `sh`, `bash`, `zsh`, or a similar POSIX shell through `-c`. Claude Code reads that text too, so `bash -c 'rm -rf ~'` is caught.

Quoting changes the result:

```bash
# Treated as a critical-path removal
find . -name '*.tmp' -exec sh -c "rm -rf \"$1\"/*" _ {} \;

# Not flagged
find . -name '*.tmp' -exec sh -c 'rm -rf "$1"/*' _ {} \;
```

With double quotes, the invoking shell expands `$1` before the inner shell receives the script, and the command becomes a removal from the filesystem root once per match. With single quotes, `$1` is bound to a real value inside the inner shell.

## Limits and the off switch

If `CLAUDE_CODE_DISABLE_INLINE_SHELL_RM_PROMPT=1` is set in the environment that launches Claude Code, the check on a critical path typed directly in a `-c` script, such as `~`, is off.

The check can miss some commands, so it doesn't replace an operating-system control such as sandboxing. Outside plan mode, and outside auto mode from v2.1.345, the sandbox's auto-allow mode can approve some recognized removals inside inline scripts with no prompt.